**I'm certain `CLAUDE_CODE_TMPDIR` used to work from our repo's `.claude/settings.json`. Am I misremembering?**

Your memory is accurate for older releases. Before Claude Code v2.1.251, project and local settings could use `env` to set the variables that choose where Claude Code writes its files, `CLAUDE_CODE_TMPDIR` among them, and the variables that export session content, such as `OTEL_LOG_RAW_API_BODIES`. `HOME` and `XDG_CONFIG_HOME` were exceptions that those files couldn't set even then.

A second tightening came later. Before v2.1.290, project and local settings could also set the dialog timer variables and `CLAUDE_CODE_DISABLE_ATTACHMENTS`, which turns off attachment processing.

From those versions onward, Claude Code drops these variables from project and local files. Move them to your shell, user settings (`~/.claude/settings.json`), or managed settings.